**Design note: moving research work from chat to a handed-off workflow**

This note sets out an approach for a life-sciences researcher, based on the Claude Academy course AI Fluency for Scientists (beta).

**Problem.** A chat requires the researcher to direct every step, so the AI saves time only while the researcher is there. Working agentically, which means handing over a whole workflow, is the alternative the course teaches.

**Decision 1: plan first.** Before an AI receives any work, the researcher develops a plan for collaborating with it and sets rules about which data they feel comfortable sharing. The course also teaches how to get help analyzing sensitive data without sharing the data itself.

**Decision 2: supply lasting context.** Generic answers are what AIs tend to give when they lack context about the work. The researcher therefore describes their research, methods and goals, and makes that context persist from one session to the next.

**Decision 3: require checkable answers.** Requests ask for the code, the assumptions and the sources to be shown, so that the researcher can verify what comes back.

**Decision 4: hand off, then test.** Delegating a workflow is paired with testing whether its result can be trusted. The course section titled "Learn to work agentically" covers both parts.

**Outcomes.** That section yields two things: a tested skill that performs part of the researcher's work the way the researcher would, and an agent that reports on the field every week.